Clinical data abstraction is the work of turning patient records into registry-ready data, meaning data that a hospital can submit to a clinical registry. Trained abstractors read through charts, interpret physician notes, reconcile conflicting documentation and apply clinical judgment where the record isn't clear. According to Anthropic's April 8, 2026 article on Carta Healthcare, a routine case can take 60 minutes and a complex one can take five or six hours. For a large health system, the article says, that adds up to more than 11,000 hours of skilled labor annually for a single registry program.